**Q: New to Claude Code in VS Code. When Claude starts a slow command, am I stuck waiting until it finishes? And if I can push it aside, where would I see what it printed?**

You can move it aside. Claude Code 2.1.287 (October 1, 2026) added a "Run in background" option in VS Code for a running command or sub-agent. Choosing it moves that work to the background so that you can keep working.

For the output, look at the agent map in VS Code. The same release began showing the output of background shells and Monitors on their cards there.